A startup founder has a draft statement with several bracketed placeholders left, and her team has so far planned only a trial on a public example. The Binder Gauntlet guide in Anthropic's anthropics/life-sciences repository gives advice on both matters for its declared use case template.

She should replace every bracketed item and name the target classes that the team actually works on. The guide's reason is that a reviewer reads the phrase "named targets in our discovery portfolio" together with that list. The template's own examples include immune-checkpoint receptors, cytokines and their receptors, and enzymes.

If the first runs use only the guide's public sample target, she can add this sentence:

> "Initial evaluation uses public PD-L1 structures that the guide's sample script fetches from the Protein Data Bank."